Farah is on platform duty with two problems: a build that ends in a wall of red text, and a Kubernetes pod shown as failing on the dashboard. Claude Code can debug both if she gives it the evidence.

For the build, she pastes the error output into the prompt first, then sends:

```text
here is a build error. fix the root cause and verify the build succeeds
```

That wording asks for the underlying cause and includes a check. For the pod, she pastes, drags, or @-mentions (types `@` to reference the file) a screenshot of the dashboard, then sends:

```text
here is a screenshot of our Kubernetes dashboard. walk me through why this pod is failing and give me the exact commands to fix it
```

In both cases the artifact goes in ahead of the request, and Claude reads the actual error or image instead of her description.